Every so often, the morning after developers update Claude Code, a site reliability engineer gets tickets saying a new feature fails behind the company gateway. Each time she adds one more name to the gateway's list of permitted headers and fields.

The allowlist causes the tickets. A gateway pinned to what it has already observed removes the header or field of the next capability, and that capability breaks on the very release that introduces it. When the gateway forwards to an Anthropic-format upstream, it should send `anthropic-*` request headers and request body fields along unchanged, without filtering them against today's names.

One case differs. With a non-Anthropic upstream such as Amazon Bedrock or Google Cloud's Agent Platform (formerly Vertex AI), the schemas don't match, and bridging that difference is the gateway's responsibility.